prismarine-viewer issue #250 is the reason the viewer in Anthropic's Agent Battle workshop can appear blank blue underground: the viewer does not render y<0. Running `npm install` applies a postinstall patch for it. With an old `node_modules` directory, the fix is to run the command below and then hard-refresh the page (Cmd-Shift-R). The HUD overlay works whether or not the patch is in place.

```bash
(cd bot && node patch-viewer.cjs) && ./setup.sh --restart
```